Allowing zero hosts doesn't cut Claude Code's sandboxed Bash commands off from the network. The default leaves any website or server you haven't allowed up to the permission mode, so a connection can still go through. If you want those connections refused outright and without being asked, open `~/.claude/settings.json` and give `sandbox.network.strictAllowlist` the value `true`.

```json
{"sandbox": {"network": {"strictAllowlist": true}}}
```